**Q: An AI assistant generated PHP for me that calls `withRawResponse()` on the Anthropic client. My editor can't find that method. Did I install the wrong version?**

The generated code is wrong, because the Claude API PHP SDK has no `withRawResponse()`. Access to the HTTP response goes through the `->raw` property instead:

```php
$response = $client->messages->raw->create([
    'model' => 'claude-opus-5-6',
    'maxTokens' => 1024,
    'messages' => [['role' => 'user', 'content' => 'Hello']],
]);
$message = $response->parse();
```

Methods under `->raw` take one array of camelCase keys rather than named arguments, and `parse()` produces the normal result. For beta calls, the same pattern lives at `$client->beta->messages->raw`, where `'betas'` is one more key in that array.